# Lecture notes: the backward walk in Claude prompt caching

Today's topic is how the Claude Messages API decides whether a request can reuse cached work. A breakpoint is a content block that carries `cache_control`, and blocks are numbered here from the start of the prompt.

**1. Writing is narrow and reading is wider.** The system stores an entry at a breakpoint and at no earlier position. A read may match at the breakpoint itself or further back, but only where some prior request left an entry. Text that merely stayed the same has no entry unless a breakpoint once sat on it.

**2. The walk has a limit.** The system tests the breakpoint, then steps back one block at a time through at most 20 positions. This range is the lookback window, and the breakpoint counts as position one. From block 35, the last block tested is 16. An entry at block 15 misses by a single position, so that request gets no hit.

**3. A hit splits the request.** Suppose a 15-block request marks block 15, and an earlier turn wrote at block 10. The walk matches at 10, blocks 11 through 15 are processed fresh, and block 15 receives a new entry.

**4. An empty window usually ends the search.** Checking stops when the window holds no match, unless the request has another explicit breakpoint. In that case it resumes from there. Give the 35-block request an extra `cache_control` on block 15, and a second window opens at 15 and finds the entry that the earlier turn wrote.